Answering the same conversation three times is easy to do when it shows up as a Slack thread, a Teams ping and an email. In a Claude Cowork sweep of unread messages, the three can be merged into one item that takes one reply. The user gets this result by stating the grouping in the prompt: "Group everything by topic, not by app."